A limit sized only for a short reply can be too small when the Claude API is asked to summarize a conversation. Any thinking that comes before the summary draws on the same cap, and reaching the cap means no summary is returned. Anthropic's example with Claude Opus 5.6 allows 16000 tokens. The setting in question is `max_tokens` on the on-demand compaction request, part of the beta enabled by `compact-2026-09-04`.